**How a commit message can trigger a major release of the Anthropic Ruby SDK**

A major version of the Anthropic Ruby SDK is cut when a commit carries a `BREAKING CHANGE:` footer or a `!`. Since major releases are uncommon and left to maintainers, a contributor whose change affects compatibility explains that in the pull request and leaves both markers off. Messages matter this much because release-please and the changelog are driven by them: `feat(scope):`, `fix(scope):`, `docs` and `chore` are the listed types, with `ci` and `test` hidden. The format, per the repository's CLAUDE.md, is Conventional Commits.